Model names are scattered across a dozen files in a moving company's quote-email drafter, and the developer's upgrade plan is a search-and-replace afternoon. Claude Code can do the migration to a newer model instead, given this prompt:

```text
/claude-api migrate this project to the latest Claude Opus model
```

Because the drafter calls Claude in Microsoft Foundry, the result deserves a check against the Foundry portal. The `model` value must be the name of a deployment: the model ID by default, or the custom name if one was chosen. The new model also has to be deployed before it can be called. If the target is Claude Opus 5.6 (`claude-opus-5-6`), it is Hosted on Anthropic only, and it requires 30-day data retention unless the customer qualifies for zero data retention.